**Decision guide: credentials and workspaces in the Anthropic Python SDK**

The `anthropic` Python package gives you several ways to construct a Claude API client. These questions pick the right one.

*Are you developing on your own machine?* Call `anthropic.Anthropic()` and pass nothing. The SDK resolves a credential from `ANTHROPIC_API_KEY`, from `ANTHROPIC_AUTH_TOKEN`, or from an `ant auth login` profile. Prefer this to writing a key into the code.

*Must this client use one specific key that your code supplies?* That case, and only that case, calls for the explicit argument: `anthropic.Anthropic(api_key="your-api-key")`.

*Is your key not scoped to a single workspace?* Tell the API which workspace you mean by sending the `anthropic-workspace-id` header. The `default_headers` argument sets it at construction, and the value is a workspace ID that begins with `wrkspc_`.

The three answers side by side:

```python
import anthropic

# Local development: credentials come from the environment
client = anthropic.Anthropic()

# A particular key has to be injected
client = anthropic.Anthropic(api_key="your-api-key")

# The key is not scoped to one workspace
client = anthropic.Anthropic(
    default_headers={"anthropic-workspace-id": "wrkspc_..."}
)
```

The first two forms answer where the credential comes from. The third answers a separate question, which workspace is named, and in the form shown it passes no `api_key`, so the credential itself is still left to the environment.